Subsection 9.4.4, Safety Analyses, of protocols drafted by Anthropic's clinical-trial-protocol skill (anthropics/healthcare) codes adverse events (AEs) with MedDRA by System Organ Class and Preferred Term. Summary tables give the number and percentage of participants with any AE, treatment-related AEs (Possible, Probable or Definite), CTCAE Grade 3-4 AEs, serious AEs, AEs leading to dose reduction, AEs leading to discontinuation, and fatal (Grade 5) AEs. The denominator is the safety population. Arms are compared descriptively, without formal statistical testing, though a risk difference may be calculated if clinically relevant.